**`offline_access` for an already linked customer**

`offline_access` is the scope that you add to `billing:attribution` to get a refresh token in Linked billing, a beta feature of Claude Platform OAuth. It needs **Offline access** turned on for your app. Adding it for a customer who is already linked makes a new connection, the link between the customer's Claude organization and your user profile. The new connection replaces the earlier one.